The to-do list for an engineer at a code-review startup says to get Enterprise Frontier Safeguards (EFS) working on Amazon Bedrock. A colleague once connected an AWS account by typing its ID into an Anthropic web form, so the engineer assumes that the same clicks apply.

That form is **Link account** in Anthropic's Verification Portal, and its standard steps are the wrong route here. To get EFS or zero data retention (ZDR) on Amazon Bedrock, the link starts from AWS. The path depends on the goal:

- **EFS:** follow the procedure called Enterprise Frontier Safeguards on Amazon Bedrock.
- **ZDR for end customers:** follow the procedure called Set up ZDR for your end customers.
- **ZDR for the company's own use:** ask the Anthropic account team how to start.

The engineer takes the first path. Stopping early is worthwhile, because a customer can't unlink a linked cloud account alone.